Left without direction, an agent that has finished editing may try a branch such as `main` and be turned away. Only at that point does a self-hosted Claude Managed Agents server tell it which branches are allowed. You can spare the session that failed attempt by writing the destination into the prompt, choosing a branch that `git.allowed_push_refs` in the server's settings file permits, such as `agent/fix-tests` under the entry `refs/heads/agent/`.